**Troubleshooting: features missing after a configuration change in Claude Desktop on 3P**

These symptoms in a third-party (3P) deployment of Claude Desktop trace to two boolean managed-configuration keys, both `false` by default and available since version 1.2581.0.

**An MCP Apps widget shows an error, or icons and hosted previews are gone.** Check `disableNonessentialServices` ("Block nonessential services"). It blocks MCP Apps widgets, connector and site icons, hosted previews, Linux spellcheck, and GitLab and Gerrit status.

**An artifact renders without its video.** Under the same key, artifacts continue to render locally, but online videos are left out.

**Excel previews changed in the Code tab.** With the key on, Excel files there preview only through Claude's workspace, which is the local VM.

**Spellcheck underlines disappeared on Linux.** The key turns them off. Windows behaves differently and still downloads a dictionary for a language that it cannot check natively.

**The pull request bar in the Code tab is stale for GitLab or Gerrit.** The key stops the bar from updating or adding GitLab merge requests and Gerrit changes, while GitHub pull requests still show. Claude Code itself may still check GitLab or Gerrit unless `disableNonessentialTelemetry` ("Block nonessential telemetry") is on too.

**A plugin's signed `.mcpb` bundle no longer runs.** Check `isDesktopExtensionSignatureRequired` ("Require signed extensions"). Its purpose is to reject desktop extensions that lack a trusted publisher's signature, but `true` also stops every plugin's `.mcpb` bundle, whether signed or not. Hooks still run in this state. They cannot check actions through the stopped server, and those actions go ahead by default.